Limiting one role to certain models, or restricting the effort levels (such as Medium or High) that everyone in an organization can pick, is possible for admins on Claude Enterprise plans. The scope is either particular roles or the entire organization, and the control covers both model access and effort. Anthropic calls this capability model entitlements, and it was in beta when the Claude changelog announced it on July 1, 2026.